Mei administers finance systems for a healthcare staffing business and is writing an inventory of everything a new Claude connection to the planning platform can call. She has sorted most entries under data, planning and editing, and two are left over that fit none of those headings.

The two belong to the Abacum plugin for Claude, and both have "skill" in the name:

```
abacum_list_skills
abacum_load_skill
```

They appear among the 24 tools on the plugin's Claude marketplace page, next to entries such as `abacum_execute_sql` and `abacum_get_scenarios`. Going by the names, one is for listing skills and the other is for loading a skill. Mei can record them in her inventory as the Abacum plugin's two skill tools, spelled exactly as shown, with the plural in the first name and the singular in the second.